"Here's what you built" is the recap part of the `wrap-up` skill in anthropics/launch-your-agent. It is a table with one row for each Claude Managed Agents primitive that now exists, giving an emoji, what the primitive is in one plain sentence, what it is set to, its live ID, and which card on the overview page shows it. Final muted rows cover primitives deliberately not used and say "see NEXT-DIRECTIONS". A run log table follows, with columns for run, rubric version, verdict and a one-line note.